Updating medical records, committing caregivers to shifts, and flagging potential abuse incidents are irreversible actions, and one Claude-based home care platform takes them in production systems while handling protected health information under HIPAA requirements. Anthropic's case study says healthcare raised the bar for the model underneath. The platform is Zingage, whose CEO, Victor Hunt, said the company is deploying agents that take consequential action in production and is not integrating a chatbot.